When a research group on a Claude Team or Enterprise plan wants its members to use scientific tools with Claude, the work is split between two roles. Availability belongs to the Organization Owner, who opens Admin settings > Connectors and clicks the "Desktop" tab at the top to make the extension reachable for the organization. Installation belongs to each member, who does it within the Claude Desktop App. This is how the ToolUniverse integration, a desktop extension, is set up for an organization.